**Admin API keys after an administrator is removed**

An admin API key in Claude for Government keeps working after the tenant administrator connected to it has been removed. This applies to keys that the removed administrator created and to keys they were given. Removing the person from the tenant administrator list does not disable any of these keys; each one works until you revoke it.